Suppose a museum-guide chatbot on Claude Haiku 5.5 produces a report saying that every tour conversation kept its reasoning. The developer cannot yet tell whether the history handling is clean or the detector was never switched on.

That doubt is why `drop_block_probe.py` has a `--self-test` option. Under preserved thinking, the API compares each `thinking` block's `signature` with the system prompt, tools and messages that precede it. A count of breaks is trustworthy only after the API has been seen reporting a conversation that was broken on purpose.

The self-test first mints a thinking block in a one-turn conversation. It then replays that block twice: once unedited as turn two, and once with the first user message changed. The edited replay should report a drop and the unedited one should not. The three requests are billed at normal rates, and both replay responses belong in the team's report.